**Promotable today, withheld later**

A version with a failed content scan can be promoted and delivered to members, then be withheld from them without any new upload. The first state holds while the Claude Enterprise Plugins API reports the scan as `warn`. The second follows when the API goes back to the newest completed scan's verdict and that verdict on the served version is `fail` or `unknown`. What starts and ends this is the allowance granted in claude.ai, which has no effect on the `content_scan` of a version already at `warn`.